Update calibration on Claude Sonnet 5 is handled in the prompt. The model writes user-facing progress updates, meaning messages to the user during a long agentic trace, and their length or contents may not suit every product. When they do not, two additions help: an explicit description of what an update should look like, and examples of such updates. Both length and content can be addressed this way.